Of the three Claude 3 models named in the README of Anthropic's GitHub prompting course, the course used the one it described as smallest, fastest and cheapest, Claude 3 Haiku. Claude 3 Opus was ranked there as the most intelligent, and Claude 3 Sonnet was also placed above Haiku in intelligence. The course, the Prompt Engineering Interactive Tutorial, now opens by warning that it is unmaintained and targeted models since retired.